**It's fine to keep the API token in a file inside my Claude Code plugin as long as it isn't in the MCP headers themselves, right?**

No. The plugin-dev toolkit's MCP authentication reference lists storing tokens in plugin files among the things plugin developers must not do. Its full list of prohibitions has six items: hardcoding tokens in headers, committing tokens to git, sharing tokens in documentation, using HTTP instead of HTTPS, storing tokens in plugin files, and logging tokens or sensitive headers. The hardcoding case is marked this way:

```json
{
  "headers": {
    "Authorization": "Bearer sk-abc123..."  // NEVER!
  }
}
```

The recommended alternative is an environment variable, written in the header as `"Bearer ${API_TOKEN}"`.